**Q: How does the Claude Code analytics dashboard figure out which pull requests had Claude's help? Does it only look at merges into main?**

No, it covers pull requests merged into any branch. The process is called PR attribution, and it runs once contribution metrics are enabled. Contribution metrics are in public beta on Claude for Teams and Claude for Enterprise plans and cover repositories hosted on github.com; organizations with Zero Data Retention enabled or customer-managed encryption keys don't get them.

For each merged PR, Claude Code takes the lines the PR added and compares them with Claude Code sessions that edited the same files. Matching lines are treated as code written with Claude Code. A session that never touched a PR's files isn't matched against that PR.